Skill discovery in a mounted GitHub repository passes three details per skill to a Claude Managed Agents (beta) agent: the skill's name, its description, and its path in the sandbox. These come from the scan of the root `.claude/skills` directory at session start. When a task matches one of the skills, the agent reads that skill's `SKILL.md`, including any scripts and resources that the skill ships. Discovery runs in cloud sandboxes and relies on the `read` tool, which is enabled by default.